Early CMEK adopters on Claude Enterprise have a date-bound search caveat. CMEK stands for customer-managed encryption keys. If your organization added its key before December 10, 2026, content added between key setup and December 10, 2026 might be missing from search until it's next updated. The caveat is conditional on the key having been added before that date.